Porting a self-hosted worker from TypeScript to Python or Go in the Claude Managed Agents beta lengthens the time a hung call to a wrapped MCP server can last when the MCP client has no timeout. In TypeScript, the error tool result arrives after about a minute, from the MCP SDK's default request timeout. Python and Go wait 325 seconds, until the worker's tool call limit fires. These per-SDK fallback limits are the backstops.